A redirect URI on a new domain sends a live Sign in with Claude app (beta) back to review. The case covers any added URI that isn't on `localhost`, `127.0.0.1`, or `[::1]` and isn't under the same proven domain as the homepage or a registered redirect URI. Both the new URI and the homepage must be on a proven domain, one verified through a DNS TXT record.